**Skills over MCP by plan: a comparison of defaults**

When the Claude changelog announced that skills from MCP servers had left beta and become generally available, it set different defaults for two groups of Claude plans. The feature, also called Skills over MCP, concerns skills (instructions for doing a task well) that an MCP server connected to Claude supplies together with its tools.

| | Pro, Max, and Ultra | Team and Enterprise |
|---|---|---|
| Default at general availability | On | Off |
| How it gets enabled | No switch to set | The organization can turn it on |

The first group needs no setup step for the feature. On Pro, Max, and Ultra it is already on.

The second group starts from the opposite position. A Team or Enterprise organization finds the feature off, and enabling it is a decision left to the organization.

That difference narrows on a scheduled date. The changelog states that on January 21, 2027, Skills over MCP turns on by default for eligible Team and Enterprise members, which gives those members the same on-by-default behavior that Pro, Max, and Ultra have at general availability. Team and Enterprise admins still have a way to decline the change: by changing two settings before January 21, 2027, they can keep the feature off.